**What self-hosted Claude Managed Agents covers**

Anthropic launched self-hosted Claude Managed Agents on November 12, 2026, as a way for a customer to operate the Managed Agents service itself. The scope was the whole service, running on the customer's own infrastructure. Self-hosted sandboxes, by comparison, put only the sandboxes under the customer's operation. A customer requested access by contacting its Anthropic account team.